A concert-venue group runs a PHP box-office site and a Ruby back-office tool, and both ask Claude to write event copy. One engineer is upgrading both to the Anthropic SDK releases for API version `2026-10-21` and wants a single checklist of which clients move their key to another header.

The two SDKs follow the same pattern:

- The main clients send `Authorization: Bearer <key>`. That covers `apiKey` on PHP's `Anthropic\Client`, `api_key:` on Ruby's `Anthropic::Client`, and `ANTHROPIC_API_KEY` for both.
- The AWS clients, `Anthropic\Aws\Client` and `Anthropic::AWSClient`, do the same for their key argument and for `ANTHROPIC_AWS_API_KEY`.
- The Foundry clients, `Anthropic\Foundry\Client` and `Anthropic::FoundryClient`, send `x-api-key`.
- `Anthropic\Bedrock\MantleClient` and `Anthropic::BedrockMantleClient` already sent a bearer token.

`Authorization` is the header that PHP's `authToken` and Ruby's `auth_token:` already use. Proxies and program code reading `X-Api-Key` need attention for the main and AWS clients.